# Checks and statements: two sources of a Security posture result

Security posture, the claude.ai page that rates an organization's Claude settings against Anthropic's recommended controls, draws on two kinds of evidence. A check is a comparison that runs automatically. An attestation is a statement that a person records about where the organization stands on a control, and it is never the output of a check. Which evidence matters depends on the kind of control.

For an **automatic control**, a check compares the current value with the recommended value and sets the result. `sso_enabled` works this way. The check decides unless an attestation is in effect.

For a **manual control**, Anthropic has no way to read the setting, for instance because it is configured in another vendor's console. A person therefore decides the result. `oauth_conditional_access` is one such control.

For an **information-only control**, neither source produces a rating. No recommended value exists to compare against, so a control like `allowed_invite_domains` is simply reported.

It would be natural to assume that attestations belong only to manual controls. They do not: most controls accept one, including automatic controls, and it makes no difference whether the check is passing or failing at the time.

Every attestation makes one of three statements:

| Label | Value | What the person states |
| --- | --- | --- |
| Completed | `completed` | The control is in place. |
| Accepted risk | `accepted_risk` | The control is absent, and the organization accepts the risk. |
| Failed | `control_failed` | The control is absent. |

Accepted risk and Failed agree that the control is not in place. They differ only in whether the organization declares that it accepts the resulting risk.